A university IT administrator runs a third-party (3P) deployment of Claude Desktop. Staff keep asking which setup they are signed in to, so she wants the sidebar to say "Engineering Faculty" with "Pilot group" beneath it.

Claude Desktop v1.24012.0 (2026-07-21) added keys for this in 3P deployments. `deploymentDisplayName` customizes the deployment name, and `deploymentDisplaySubtitle` sets an optional subtitle. Both show in the account menu and sidebar.

That release also added `userContentRendererUrl`, the HTTPS origin that renders artifact and file previews. She leaves it unset, so the default Anthropic-hosted renderer is used.

One later change matters if a bootstrap server delivers her configuration. v1.25927.0 (2026-08-04) made a breaking change to the nested v2 bootstrap response: the two display keys moved under `appearance`, and `userContentRendererUrl` moved under `workspace`. The flat MDM key names were unchanged.